# Worked example: revising one paragraph of a project plan in Claude

Suppose a user asks Claude, in Cowork, to write a project plan. The same sequence would apply in chat, and it would apply to a report or a brief, since Anthropic names all three as kinds of draft that open next to the conversation. The plan appears in a side panel beside the chat. Anthropic's changelog lists this behavior under Artifacts, a feature of Claude.

The user reads the plan and is happy with most of it, but finds the paragraph on scheduling too long. One way to ask for a fix would be to spell out the location in words, with something like "in the paragraph about scheduling, after the list of goals." In-place editing makes that description unnecessary. The user selects the scheduling paragraph in the draft and types the request, for instance "make this shorter." Claude edits that spot, and the other passages of the plan are left as they were.

The request therefore has two parts, each with its own job:

| Part of the request | What the user does | What it tells Claude |
|---|---|---|
| Location | Highlights a passage in the draft | Which spot to edit |
| Instruction | Types the desired change | What to do to that spot |

At no point does the user leave Claude. Anthropic states the benefit this way: "You don't have to switch apps or describe which paragraph you mean."